Teams that run SAP HANA, whether in SAP HANA Cloud or on-premise, can bring more than 150 database tools into Claude Code by installing one plugin. The tools reach Claude Code via the Model Context Protocol, abbreviated MCP. That plugin is called SAP HANA CLI, and its entry in the Claude marketplace is found at claude.com/marketplace/plugins/sap-hana-cli.